**A model upgrade may also mean a region change**

Swapping in a newer model ID is not always the whole upgrade on Claude Models on Google Cloud (Google managed). Consider a client configured with `"us-east5"` that moves from Claude Sonnet 4.6 to Claude Sonnet 5.5. That region value points at a regional endpoint, and regional endpoints do not serve models newer than Claude Sonnet 4.6. The client needs `"us"` or `"eu"`, which are multi-region endpoints, or `"global"`, the global endpoint.